**Q: What goes in MCP's GitHub Issues?**

Actionable items go there. SEP-994, the Model Context Protocol (MCP) communication proposal created on 2025-07-17, lists four kinds:

1. bug reports with reproducible steps
2. documentation improvements
3. CI/CD and infrastructure issues
4. release tasks and milestone tracking

When you file a bug, include the steps that reproduce it. Something open-ended, like roadmap planning or a community poll, belongs in the project's GitHub Discussions, which SEP-994 assigns to structured long-form conversation. Security-sensitive issues follow the separate process defined in the project's SECURITY.md.